`websocket-js-sample` is Zoom's WebSocket connection demo, and `websocket-redis-example` shows WebSocket with Redis. Two more official repositories share their place among Zoom's REST API samples: `task-manager-sample` is a unified build flow showcase, and `sample-registration-app` demonstrates webinar registration with rate limits. The Zoom plugin in Anthropic's knowledge-work-plugins repository includes all four in its curated list of github.com/zoom repositories.